# Questions and Answers About Claude for Google Workspace

**What is it, and who could use it at announcement?**
Claude for Google Workspace is an add-on that brings Claude into Google Docs, Sheets, and Slides, where users work with it directly in their open files. Anthropic announced on October 6, 2026 that it was in public beta on all paid Claude plans.

**How does it treat small and large edits in Docs?**
Claude can make a small change in place, such as fixing a sentence or restyling a heading, without touching the formatting around it. Bigger rewrites can come as suggestion cards in the sidebar. A card highlights the passage that would change, and the user applies or dismisses it.

**Can it do data work in Sheets?**
Yes. Claude can write formulas, add tabs, and build pivot tables and native Sheets charts. When a task calls for joins or data cleaning, it can pull a range into Python and write the results back into the sheet. One Anthropic example begins with an empty sheet and attached source files: the user requests a Q3 budget vs. actuals report with a tab for each team and a summary chart, and Claude can flag anything over the budget.

**Can it draw on other systems?**
In Anthropic's quarterly business review (QBR) example, Claude can take account history from Salesforce and recent call notes through the Google Drive connector. Saving that QBR format as a skill lets a team follow the same format and steps for its next deck.

**When is it better to begin in Claude?**
The separate Google Docs, Sheets, and Slides connectors (beta) let Claude create and edit Google files from a chat. According to Anthropic, starting there makes most sense for a new file or for work that spans several files.